Faster resolution of exceptions, less manual effort and better financial accuracy are the three aims behind a close-automation capability described on the Claude Marketplace. The listing pursues them by automating record-to-report activities, a group that includes reconciliations, transaction matching and consolidation. The capability is titled "Accelerate the financial close" and belongs to BlackLine, whose listing makes these claims.